To check how much a Claude agent session is reusing its prompt prefixes, look at the session's usage, which shows cache reads (content retrieved from the cache) alongside cache writes (content newly placed in it). The entries behind those figures have a default lifetime of 5 minutes. This is how prompt caching works in Managed Agents, where the feature is in beta and always on, so a developer can observe it without first opting in.